**Q: Since the GrowSurf plugin is in the Claude marketplace, Anthropic has checked that its tools work and will stay the same, right?**

No. The Claude marketplace page for the GrowSurf plugin says otherwise: "Only use plugins from developers you trust. Anthropic does not control which tools developers make available and cannot verify that they will work as intended or that they won’t change." The warning has two parts. Anthropic does not control the set of tools that a developer offers, and it cannot confirm either that those tools behave as intended or that they will remain as they are. Before connecting a GrowSurf account, the page's advice is to decide whether you trust the plugin's developer.